`app.sendMessage`, called from an MCP App's view (one rendered instance of the app's UI in Claude), can lead Claude to fill the user's message box with the view's text. When that happens, a caution can appear above the box, and its opening words are "Use caution before running this prompt." If the user already has a draft in the message box, Claude leaves it in place unless the user agrees to have it replaced.